**Q: Do the Anthropic C# SDK tests hit a real API? What's the thing on port 4010?**

Port 4010 is a Node-based mock API server, `./scripts/mock`, which `./scripts/test` starts first. You can point `TEST_API_BASE_URL` elsewhere to use a different address. Only the generated `Services` tests and their `*MultiClientTest` wrappers talk to the mock server. Everything else in anthropics/anthropic-sdk-csharp, including the generated `Models` tests, runs without it. There are also live tests against real cloud providers, and those run only when `ANTHROPIC_LIVE=1` is set.